**Q: We're planning a branded Zoom meeting with a presentation layout, and I'd also like a name tag overlay on my own camera. My understanding is that those two can be active together. True?**

That is correct. In the Zoom Apps SDK Layers API, Camera mode and Presentation mode can run simultaneously, as the Layers API reference in the partner-built Zoom plugin for Claude states among its constraints. Presentation mode is the `immersive` view with the `rectangle` cutout, showing full-width participant video tiles. Camera mode is an overlay on the user's own camera feed and affects only that user's video stream. The limits on the immersive side still hold: only a meeting host can set the immersive context, and only one immersive context can exist at a time.